**`data` and `created_at` in a remote session transcript**

In the response of the Compliance API's Retrieve remote session messages endpoint, `data` is the array of transcript turns for the current page. Each entry has a unique `id` such as `csev_abc123`, and the entries are ordered by transcript position. The `created_at` field on an entry is a commit timestamp. Under concurrent writes it may tie or invert, so a client should not re-sort messages by it.